**When a plugin connects mid-conversation**

A plugin or MCP server that connects after the first request may add entries to the declared tool set, and a permission change or feature flag may remove some. A description can shift too, for example when a `lookup_order` tool's text gains "Today is 2026-09-02." On Claude Fable 5.1 and other models with preserved thinking, the Claude API requires the tool set to match the one recorded when each thinking block was produced, so such changes can invalidate earlier reasoning. A code review should ask whether live state or dynamic rendering feeds the `tools` parameter.